What did this session change in its memory stores? For Claude Managed Agents, the Console session viewer answers that by listing memory stores along with the per-session memory changes. The same place shows mounted files, repos, the files in `/mnt/session/outputs` and the skills under `/workspace/skills`. A Developer or Admin, the only roles with access, finds all of it in the **Resources** tab of the Inspector side panel.